**What does one entry in the MCP `tools` array look like?**

Here is the sample tool from a `tools/list` response in Model Context Protocol (MCP) version 2026-07-28:

```json
{
  "name": "get_weather",
  "title": "Weather Information Provider",
  "description": "Get current weather information for a location",
  "inputSchema": {
    "type": "object",
    "properties": {
      "location": {
        "type": "string",
        "description": "City name or zip code"
      }
    },
    "required": ["location"]
  },
  "icons": [
    {
      "src": "https://example.com/weather-icon.png",
      "mimeType": "image/png",
      "sizes": ["48x48"]
    }
  ]
}
```

The `name` is the tool's unique identifier, while `title` and `description` are human-readable text. The `inputSchema` is a JSON Schema for the expected parameters, here an object with one required string called `location`. Each item in `icons` carries `src`, `mimeType` and `sizes`.